**I don't use structured outputs at all, just tools with `strict: true`. So the schema caching rules for Claude don't concern me, correct?**

They do apply to you. Strict tool use, which is what setting `strict: true` on a tool turns on, uses the same grammar pipeline as Claude's structured outputs. It is therefore covered by the same zero data retention (ZDR) terms, and its eligibility is qualified in the same way.

In practice, that means three things. The JSON schema is cached for up to 24 hours since last use, and it is the only thing cached. Your prompts and Claude's outputs are not stored. Finally, restrictions apply to Covered Models.